**Q: I've got a Claude Code command that marks a feature as done and another that writes release notes. It would be nice if the second one knew what the first one did. Is there a simple way to wire that up?**

A marker file does it. The Cross-Command Communication pattern, in the advanced-workflows reference of the command-development skill in Anthropic's plugin-dev plugin, has slash commands signal each other through a flag on disk. The first command declares `allowed-tools: Write` and creates a file such as `.claude/feature-complete.flag`. Other commands test whether that file exists. The example release-notes command, which declares `allowed-tools: Read, Bash(git:*)`, checks like this:

```markdown
if [ -f .claude/feature-complete.flag ]; then
  Feature ready for release notes
fi
```

In the template, the same flag also signals `/integration-test` and `/docs-generate` that the feature is ready for them.